**Fixing failed authentication for a Claude connector**

A Claude connector links Claude to an outside service after the user authenticates with that service. When authentication fails, first disconnect the connector and connect it again, working in a private window with other Claude tabs closed. If the failure continues, remove Claude's access in the service's own settings and connect once more. The service's admin may also need to turn on access.